A company builds clinic software whose customer records include protected health information (PHI). A developer adding per-customer attribution for the Claude API notices the `metadata` field and considers copying whole records into it for convenience.

The attribution feature is user profiles, created with `POST /v1/user_profiles`, which let Anthropic apply a safety restriction or ban to one end customer instead of an entire organization. PHI must stay out of them, because the user profiles API isn't a HIPAA-eligible service. The rule covers the whole profile, including `name`, `metadata` and `external_user_details`.

Leaving those details out doesn't block attribution. Every field is optional for an end customer who uses your product, and no identifying information is needed to create or use a profile. The developer can create each profile without health data, then store the returned `uprof_` ID and send it on requests.